**Registering an individual end-user of your product**

A platform registering an individual end-user of its own product on the Claude API does not need to declare that relationship, because new user profiles assume it. Posting to `/v1/user_profiles` without the relevant field yields a profile marked `"application"`. A platform that resells Claude access to a company would set `"passthrough"` instead. The field holding either value is `access_type`, an optional parameter of the Create User Profile request.